`qbo_accounting_get_sales_by_product_summary` ignores the dates it is given, and the QuickBooks report traps file in Anthropic's Small Business plugin calls this worse than a wrong total because it destroys every comparison built on the call. Requests for this quarter and for last quarter produce the same number twice. Each product's growth rate then computes to exactly zero, so the trend reads as flat whatever actually happened. A "top and bottom performers this quarter" list made from it is silently year-to-date.